**Worked example: a media control bar with Zoom's React hooks**

Suppose a React app has already joined a Zoom Video SDK session and now needs a row of controls. Four hooks from `@zoom/videosdk-react` cover it, as documented by the partner-built Zoom plugin for Claude in Anthropic's knowledge-work-plugins repository.

```tsx
const myself = useMyself();
const { isVideoOn, toggleVideo, setVideo } = useVideoState();
const { isAudioMuted, isCapturingAudio, toggleMute, toggleCapture } = useAudioState();
const { ScreenshareRef, startScreenshare } = useScreenshare();

return (
  <div>
    {myself.userName} - {myself.bVideoOn ? 'Video On' : 'Video Off'}
    <button onClick={() => toggleVideo({ fps: 30 })}>
      {isVideoOn ? 'Turn Off Video' : 'Turn On Video'}
    </button>
    <button onClick={() => setVideo(true, { fps: 15 })}>
      Enable Video
    </button>
    <button onClick={toggleMute}>
      {isAudioMuted ? 'Unmute' : 'Mute'}
    </button>
    <button onClick={toggleCapture}>
      {isCapturingAudio ? 'Stop Audio' : 'Start Audio'}
    </button>
    <LocalScreenShareComponent ref={ScreenshareRef} />
    <button onClick={() => startScreenshare({ audio: true })}>
      Start Screen Share
    </button>
  </div>
);
```

The label at the top comes from `useMyself()`, which gives the local user in the current session. Here it supplies `userName` and `bVideoOn`.

Both video buttons rely on `useVideoState()`, the hook for video capture state. `toggleVideo` flips video between on and off, whereas `setVideo` takes the desired state as its first argument. Each accepts an `fps` option, 30 for the toggle and 15 for the explicit call in this example.

Audio needs two buttons because `useAudioState()` treats muting and capture as separate matters. `isAudioMuted` and `toggleMute` handle mute, and `isCapturingAudio` and `toggleCapture` start and stop audio capture. The hook also returns `setMute` and `setCapture`, which this bar does not use.

Screen sharing takes two pieces from `useScreenshare()`. `ScreenshareRef` goes to `LocalScreenShareComponent` as its `ref`, and `startScreenshare` launches the share, here with `{ audio: true }`.